Members of The L Suite who want in-house counsel insights while working with Claude can find a plugin for that purpose in the Claude marketplace. People outside the membership cannot use it, because the listing is marked "Members Only". The L Suite itself is the maker of the plugin, which goes by the name Lloyd.